**Checklist before committing to an agent?**

*Some of our tickets need unpredictable lookups. What should I verify before letting Claude pick its own steps?*

Answer three questions about the task:

- Does a better result justify the higher cost and longer wait?
- Is this a kind of task that Claude does well?
- Can tests, a review, or a rollback catch a wrong step and recover from it?

A single no means you stay with a workflow (fixed steps in your code) or a single request. For support tickets, keep the workflow for the kinds whose steps you can list, and pass the rest to a person. Having a person approve each refund is one way to make the third answer yes.